Field technicians at Ingrid's company use a tablet assistant over patchy connections. Whenever its stored list of resources ages out and the refresh fails, the app shows an empty screen, although a perfectly readable older copy sits on the device.

Ingrid's app is a Model Context Protocol (MCP) client, and MCP proposal SEP-2549 (created 2026-04-09, Final) allows a gentler fallback. Servers attach `ttlMs`, a lifetime in milliseconds, and a response past that lifetime is called stale. A client SHOULD re-fetch a stale response on next access, but it MAY serve the stale response if errors occur while re-fetching, for example from network issues or server downtime. The lifetime is a hint about how long data can safely be relied on. Ingrid keeps the expired `resources/list` result and shows it when the new request fails. SEP-2549 records the accepted design; the current specification is authoritative.